Juno's prompts for its Claude-based chronic illness assistant draw on motivational theory, guiding people toward their own realizations rather than naming what's wrong. They also rely on CEO Marshall Gould's Oxford research, which showed that people with chronic illness engage roughly eight times more with encouragement and small wins than with negative content. Juno's semantic analysis shows user mood often dipping over the first few sessions, when Juno isn't simply telling people what they want to hear, and then climbing over time.